**Can a Claude Code slash command gather repo info up front?**

*My custom command needs the state of the working tree every time. I'd like to avoid Claude spending a turn just to fetch it.*

Yes. Slash commands in Claude Code can include inline Bash, meaning shell commands written into the command itself. Their purpose is to pre-compute information without extra model calls. The typical example is the one you need:

```
git status
```

With that included as inline Bash, the working-tree state is computed as part of the slash command, and no additional model call is spent on obtaining it. This fits any command that starts from the same piece of shell output on every run.